After a create request is refused over a bad seeding event, there is no half-built session to clean up in Claude Managed Agents (beta). Take ten opening events, of which nine are fine and one breaks a content rule: the whole call fails and nothing is created. The content rules in play match those of the send events endpoint, so content that endpoint would refuse is refused here as well. This is the all-or-nothing validation of `initial_events`.